**Someone told me the computer toolset preprocesses images before upload. So `zoom` crops are safe at any size?**

They aren't. The computer toolset in the Python and TypeScript SDKs (`BetaAbstractComputerToolset20260801`, in beta) does no image processing at all. It never reads an image and never resizes one, and that applies equally to full screenshots and to the images your `zoom` tool returns. Your desktop driver, the subclass that operates the machine, is the only place where scaling happens.

An oversized image is costly: the Claude API rejects an image that exceeds the model's limits, and the rejection ends the run. Scale both kinds of image inside the driver so they fit the model's image limits before you return a `BetaScreenshotResult`.